**Opus, Sonnet and Haiku labels don't determine advisor pairings**

Family names such as Opus, Sonnet and Haiku are no guide to valid pairs in the Claude API's advisor tool (beta). The advisor (tool `model`) must be at least as capable as the executor (request `model`), and validity is set per model version. A `claude-opus-4-6` executor accepts `claude-haiku-5-5` and `claude-sonnet-5`, and a `claude-opus-4-8` executor accepts `claude-sonnet-5-5`. Meanwhile `claude-sonnet-5` and `claude-haiku-5-5` executors do not accept `claude-opus-4-6`; such a request returns `400 invalid_request_error`.